An operations coordinator asks for a morning check across the whole catalogue and dreads finding dozens of separate pings in Slack. StockPilot's notify-templates skill, from the anthropics/cwc-workshops repository, handles this under the heading "Batch, don't spam".

For sweeps, meaning passes over many SKUs, and for daily checks, the skill tells Claude to send "one summary notification", not one per SKU. Claude is to compose a single message that lists the SKUs that were actioned, along with any that were deferred, and send it once, at the end.

The skill's low-stock alert template, which reports on-hand quantity, reorder point and days of cover for one item, is meant for a single-SKU task and is not to be repeated down a sweep. Separate alerts per SKU apply when the task explicitly asks for them, for instance a personalized alert for each of the top 10.